From his shell, a game developer named Emeka tried to hand a slash command to a Claude Code conversation that was still working in the background. The session never opened, and the output included `Your prompt was not sent to it`.

Normally `claude --resume <session> "prompt"` sends the prompt to a running background session as its next turn and then attaches the terminal. Claude Code withholds the prompt in two situations: when it starts with `/` or `!`, and, for any prompt at all, while the session is waiting on your answer to a question. In both, Claude Code doesn't open the session, and its message includes `Your prompt was not sent to it` along with the reason.

Emeka's prompt began with `/`. Leaving the prompt off lets the command attach to the running session:

```bash
claude --resume <session>
```